**After a few rounds of tuning my Claude prompt, the train score climbed nicely but the held-out score hasn't budged. What's going on?**

Look at how the split was made. A healthy gain on train alongside a flat held-out set is the symptom of a train slice selected by low baseline score.

When train is built from the worst-scoring cases, they tend to score better on re-run through regression to the mean, whether or not your changes helped. The fixes are also shaped around pathological cases, so they target the tail and do little for the wider population that the held-out set represents. If your split was chosen this way, re-draw it at random, stratified by `tags[0]` (each case's first tag).